On whose behalf does a Claude Managed Agents (beta) agent act when it signs up for an account on an outside website, leaves records there, or does something the site's terms of service forbid? It acts for the developer who runs it. All three outcomes are possible when a cloud environment is configured with `unrestricted` networking, the mode that opens the sandbox to every internet host not on a general safety blocklist.